**Rewinding code right after `/branch` in Claude Code**

Running `/branch` leaves Claude Code with file backups to copy over to the new session, and that copy may be unfinished if you try to restore code immediately. An early attempt alters nothing, and the fix is a repeat: pick the identical point in `/rewind` once more. Claude Code describes the situation with the text `The file backups are still being copied. Nothing was changed. Try again in a moment.`